A 400 error comes back when a Messages API request to `claude-fable-5-2` or `claude-mythos-5-2` tries to switch thinking off with `thinking: {type: "disabled"}`. The same status is returned for manual extended thinking, written as `thinking: {type: "enabled", budget_tokens: N}`. Claude Fable 5.2 and Claude Mythos 5.2 decide for themselves when thinking is needed and how much of it to do. That always-on behavior is called adaptive thinking, and it carries over unchanged from Claude Fable 5.1.